Nadia runs the traffic inspection appliances for an agency with several network exits. A developer reports that he accepts the certificate, approves in the browser, and then the login ends with `The gateway's TLS certificate changed during sign-in`.

In Claude Code connected to Claude for Government, where it is in early access, this message means that the agency's TLS inspection presented a different certificate later in the same sign-in. It differs from `TLS certificate changed since you connected`, which asks a user to run `/login` and accept a new fingerprint.

The fix is on Nadia's side of the network. She configures every inspecting appliance to present the same certificate for the gateway's host on every connection. The host is the one in the `forceLoginGatewayUrl` address of the device's managed settings. After that change, the developer signs in again.